**Pointing a rule at a vendor's new URL layout**

A bicycle rental company's fleet vendor moved its documentation from `/manuals/` to `/docs/`. The developer wonders whether retargeting Claude's access means resending the whole rule.

It doesn't. The rule is a domain entry in a Claude Tag Bundle, and the Claude Tag API (beta, Claude Enterprise organizations only) updates it partially through `POST /domains/{domain_id}` under the Bundle's URL. The request takes `match`, `action`, or both. Omitted fields keep their values, including those nested in `match`.

```python
client = anthropic.Anthropic()

client.beta.organization.claude_tag.bundles.domains.update(
    "apr_01Tk7mWb4XcQ9dF2yLs8Vn3e",
    bundle_id="capp_011CZkZjLP1cWxj5EtMmdgbq",
    match={"path_patterns": ["^/docs/"]},
)
```

This Python call leaves the action, ports and methods alone. A list that is sent replaces the stored one, so `^/manuals/` disappears. Keeping both paths during the move requires sending `["^/manuals/", "^/docs/"]`.